**Letter to a teammate taking over the Claude async tool loop**

You inherit a Python loop that calls the Claude Messages API with async tools. A slow call gets a running result right away, and its outcome follows as a late result. The code grew from Anthropic's tutorial, and three spots need care.

First, never let a tool's exception escape. A quick tool that fails, or a slow one that can't start, gets a `failed` answer, as our own `get_schema` tool does:

```python
try:
    result = {"type": "tool_result", "tool_use_id": call.id,
              "content": get_schema(call.input)}
except Exception as error:
    result = {"type": "tool_result", "tool_use_id": call.id,
              "content": f"get_schema {call.input}: {error}", "status": "failed"}
```

Without the `except`, the loop dies holding Claude's unstored response and the late results it was about to send. Their calls stay `running`, and resending the conversation can produce the `unexpected tool_use_id` error.

Second, progress updates are still on the wish list. The code that waits for and collects results notices only finished calls, so it must start noticing new output. The helper that adds results also needs work. It can't rely on `status`, which is identical for a call's first running result and for a progress update. Whenever it skips an update, hold on to that output and send no request.

Third, follow-up messages from users can't be dropped into the last message, because that helper expects only results there and rebuilds it. Keep the user's text separately and have the helper assemble each `user` message, text after results. Also cut the waiting short when the user writes, whether the loop is holding a `wait` call unanswered or idling after Claude's turn ended.